**Knowing what a skill does before switching it on**

Before enabling a skill, one of the repeatable workflows that can be taught to Claude, a user may want to see precisely what it will do. Anthropic's answer, announced on December 18, 2025, is the skill preview, which shows everything the skill contains. For a skill that is already in place and needs changes, Claude itself can help with the editing.